# Decision guide: controlling who uses a connector in Claude Desktop on 3P

Administrators of Claude Desktop on 3P define MCP connectors in `managedMcpServers`. Several settings look like off switches but do different jobs.

| Goal | Use |
| - | - |
| Offer a connector that people opt into | `defaultState` set to `off` |
| Have it active from the start | `defaultState` set to `on`, or left unset |
| Keep it away from users | Remove the entry, or block its tools with `toolPolicy` |
| Govern the tools of a plugin's server | An entry whose `transport` is policy-only |

**Opt-in is not enforcement.** `defaultState` picks the initial position of the switch for each person, and every user remains free to turn the connector on.

**New connector or existing one?** Adding `off` to a connector that is already in use has an immediate reach: it goes off for all users who never switched it on themselves, including for scheduled tasks.

**Plugin servers are different.** `defaultState` has no effect on a plugin's server that matches the entry. The `transport` field normally selects how the app connects (HTTP, legacy SSE, or a local command written `stdio`), but its policy-only option connects to nothing and exists to set a plugin server's tool policy.

**Does the connector supply web fetch?** A remote entry with `replacesBuiltinTools` serves Claude's page fetches through one of its own tools. Think twice before starting that connector `off`, because web fetch stops for anyone who is given the server and has it turned off. To keep the built-in fetch from being used elsewhere, also list `WebFetch` in `disabledBuiltinTools`. That covers older versions, Claude Code outside the app, and groups without the server.